**How low can a thinking budget go?**

1,024 tokens is the lower limit for a fixed thinking budget on the Claude API. A developer who tries 512, or even 1,023, for brief thinking gets a rejection, and has to raise the value to 1,024 or more. The parameter is extended thinking's `budget_tokens`, and the 400 `invalid_request_error` reads `thinking.enabled.budget_tokens: Input should be greater than or equal to 1024`.